**Move the key only if the request has it (Ruby)**

Restoring `x-api-key` for a proxy should apply to requests that carry the Claude API key and to no others. A request that was redirected to another origin doesn't carry it, so the Ruby code below checks first and rewrites second:

```ruby
send_x_api_key = lambda do |req, nxt|
  next nxt.call(req) unless req.headers["authorization"] == "Bearer #{api_key}"
  nxt.call(req.with(headers: {**req.headers.except("authorization"), "x-api-key" => api_key}))
end

client = Anthropic::Client.new(api_key: api_key, middleware: send_x_api_key)
```

In the Anthropic Ruby SDK for API version `2026-10-21`, the lambda is attached through the `middleware:` argument of `Anthropic::Client.new`.